DXC Technology set five criteria before choosing a model for its insurance platforms, according to Anthropic's case study. They were governance by default, with every action traceable; production over pilots; a focus on the core, because 25% of an insurer's cost sits in underwriting and 75% in claims; returns measurable decision by decision; and speed to value. Claude met this bar in the evaluations and benchmarks that DXC ran.